An `mcp_oauth` credential with a refresh token is the preferred kind of vault credential wherever the service supports OAuth. It is favored over a long-lived static token. In the Anthropic Terraform provider (in beta), vault credentials are managed as `anthropic_beta_vault_credential` resources, and the Claude API matches each one to an agent's MCP server by its URL.